ZDR (zero data retention) on Covered Models, when a Claude Platform vendor's customers apply to Anthropic for it, is assembled from three parts. The vendor's Legacy ZDR arrangement is what provides ZDR. The Platform Zero Data Retention terms extend it to the Covered Models that they cover. Anthropic's approval then sets which of the vendor's customers, known as end customers, can use ZDR on those models.